# Briefing: Credentials in the Zoom Plugin's Meeting Dashboard Example

**Subject.** The meeting dashboard example in the Zoom plugin (partner-built/zoom-plugin in anthropics/knowledge-work-plugins) is an Express server on port 3000. It serves `GET /api/meetings/:id` to fetch and track a meeting with the zoom-rest-api skill, `GET /api/meetings/:id/status` to report meeting status, and `POST /webhooks/zoom` to receive events with the webhooks skill. It reads four environment variables, three for outbound calls and one for inbound requests.

**Outbound: `ZOOM_CLIENT_ID`, `ZOOM_CLIENT_SECRET` and `ZOOM_ACCOUNT_ID`.** To get an access token, the server sends a POST with a null body to this URL:

```
https://zoom.us/oauth/token?grant_type=account_credentials&account_id=${ZOOM_ACCOUNT_ID}
```

The account ID travels in the query string. The other two values travel in the header `Authorization: Basic`, followed by the base64 encoding of `ZOOM_CLIENT_ID:ZOOM_CLIENT_SECRET`. The server reads `access_token` from the response and uses it when fetching a meeting.

**Inbound: `ZOOM_WEBHOOK_SECRET`.** The webhook receiver uses this secret as an HMAC-SHA256 key in two steps.

1. Zoom's `endpoint.url_validation` challenge is handled ahead of the signature check. The server hashes `payload.plainToken` to a hex digest and replies with JSON containing the original `plainToken` and the hash as `encryptedToken`.
2. Any other request must carry a valid signature. The server assembles `v0:{x-zm-request-timestamp}:{JSON.stringify(body)}`, takes its hex digest, puts `v0=` in front, and compares the outcome with the `x-zm-signature` header. If the two differ, the response is HTTP 401 "Invalid signature".

**Not involved.** The status endpoint reads none of the four variables, because it answers from the records that the server already holds.